Whether a tool can add a charge beyond tokens on the Claude API depends on where its code runs. When Anthropic executes the call on its infrastructure, extra fees tied to how that tool is used are possible; this is a server-side tool. When the application executes the call itself and sends back a `tool_result` block, ordinary request pricing applies, and the tool is called a client-side tool.